Where a key is made decides how widely its Compliance API scopes apply. A parent organization in Claude Enterprise can hold several linked organizations, and an administrator may want one new Enterprise Admin API key to read the Activity Feed with `read:compliance_activities` across all of them. For a new key, that reach over every linked organization comes only from creating it at admin.claude.com.